# A conversation during onboarding: should thinking be a per-message toggle?

Ines had just joined a team that builds a chat product on Claude's Messages API. She proposed to Tobias that easy messages could run with thinking turned off, so the model would answer with no reasoning first.

**Ines:** We'd flip `thinking.type` whenever a message looks simple. What's wrong with that?

**Tobias:** Each flip makes the cached messages miss. Thinking blocks we kept from previous turns are still charged as input too. And the change belongs between turns. It shouldn't happen while Claude is in a tool loop, calling tools and reading results.

**Ines:** Would our model allow it at all? We use Claude Opus 4.6 through Claude Platform on AWS.

**Tobias:** Yes. That platform shares one list with the Claude API, Amazon Bedrock (bedrock-runtime), Claude Models on Google Cloud in both the Anthropic managed and Google managed forms, and Microsoft Foundry (hosted on Anthropic). The list has Claude Opus 4.8, 4.7, 4.6 and 4.5, Claude Sonnet 5 and 4.6, and Claude Haiku 4.5. Three more qualify at `high` effort or lower only: Claude Opus 5 and Claude Haiku 5.5 using `disabled`, and Claude Sonnet 5.5 using `between_tools`.

**Ines:** Suppose we upgrade later.

**Tobias:** If the new model always thinks, as Claude Sonnet 5.6 does, thinking-off code fails. Low effort runs on both kinds of model, so it travels better.

**Ines:** I'm filling in the feature notes. What goes under data retention?

**Tobias:** Write that `/v1/messages` with `thinking` is eligible for zero data retention, and add that restrictions apply to Covered Models.

Ines rewrote the proposal to test `low` effort first and measure the response times.